Which agent gets created first, and does the helper need team settings too? A developer building regional guides for a birdwatching app is stuck on both questions.

In the Claude Managed Agents (beta) research pattern, the helper is an ordinary agent with `name`, `description`, `model`, `system` and `tools`. Create it first, because its ID goes in the lead's roster, the list of agents the lead can delegate to. Only the lead carries a `multiagent` block. In the Python SDK:

```python
tools = [{"type": "agent_toolset_20260401",
          "default_config": {"permission_policy": {"type": "auto"}},
          "configs": [{"name": n, "enabled": True} for n in ("web_fetch", "web_search")]}]

worker = client.beta.agents.create(
    name="Web researcher",
    description="Fast, low-cost, read-only researcher. Give it one well-scoped question.",
    model="claude-haiku-5-5",
    system="Answer exactly the question you are given.",
    tools=[{"type": "agent_toolset_20260401",
            "default_config": {"enabled": False, "permission_policy": {"type": "auto"}},
            "configs": [{"name": n, "enabled": True}
                        for n in ("read", "glob", "grep", "web_fetch", "web_search")]}],
)
lead = client.beta.agents.create(
    name="Research lead",
    description="Plans and synthesizes research.",
    model="claude-opus-5-6",
    system="Delegate reading to Web researcher. When there are more questions than a few spawns can cover, start a workflow run.",
    tools=tools,
    multiagent={"type": "multiagent_20261001",
                "subagents": {"type": "enabled", "predefined_agents": [worker.id, {"type": "self"}],
                              "inline_agents": {"type": "disabled"}},
                "workflows": {"type": "enabled", "predefined_agents": [worker.id],
                              "inline_agents": {"type": "disabled"}}},
)
```